`anthropic.ServerToolUseBlock` is the content block in the Anthropic Go SDK that records a call to a server tool, meaning a tool such as code execution that the Claude API runs on the server. Its `Name` field identifies the tool, and `JSON.Input.Raw()` returns the input of the call as a raw JSON string.

```go
for _, block := range response.Content {
    switch b := block.AsAny().(type) {
    case anthropic.ServerToolUseBlock:
        fmt.Println("tool:", b.Name, "input:", b.JSON.Input.Raw())
    }
}
```